Closing the MCP connection too early is the mistake to avoid when a Go program gives an MCP server's tools to the Claude API's beta tool runner: the session has to last until the runner finishes. With `github.com/modelcontextprotocol/go-sdk/mcp` imported as `mcpsdk`, the client comes from `mcpsdk.NewClient(&mcpsdk.Implementation{Name: "my-app", Version: "1.0.0"}, nil)` and is stored as `mcpClient`. The session is then opened and its close deferred:

```go
session, err := mcpClient.Connect(ctx, &mcpsdk.CommandTransport{Command: exec.Command("mcp-server")}, nil)
if err != nil { log.Fatal(err) }
defer session.Close()
```